`workspace:developer` is the default OAuth `scope` on a federation rule, the resource in Workload Identity Federation that maps a matching JWT to a service account. A token minted with this scope has the same Claude API access as a workspace API key. The scope is not always open to choice, since some products lock it when a rule is created from their flow. The create-tunnel modal of MCP tunnels is an example: the rules it creates are scoped to `workspace:manage_tunnels`.